**Who opened the connection?**

One question settles which Anthropic IP addresses belong in a firewall rule: which side starts the connection? If your application sends a request to the Claude API, or a colleague opens Claude Console or claude.ai, your network is the initiator, and the matching addresses are the ones Anthropic calls inbound. If Anthropic reaches out to you, as with a tool call landing on your MCP server, the request is incoming for you, yet its addresses are named outbound, because the naming takes Anthropic's point of view.